**Dynamic skill content becomes static in reviews**

Text that a skill normally fills in at use time is never filled in for a pull request review. A literal `$ARGUMENTS` reaches the review unchanged, like any other substitution, and a line or block containing a `!` command turns into a placeholder because the command isn't executed. This is how Code Review, a Claude Code feature, treats a skill included through `REVIEW.md`. Supplying fixed wording and the command's would-be output solves it, though the same change affects the skill's behavior in Claude Code itself.